# Two checks so the schema change isn't held up

A chess-coaching site has years of lesson sessions stored by self-hosted Claude Managed Agents on Kubernetes, roughly 40 GB in all, and an analyst often leaves a SQL console open overnight. The developer wants the upgrade's migration, the database schema change made by the new release, to get through on the first try.

First, look at `pg_stat_activity` in the database and confirm that it shows no long-running query or transaction. Either one can block the migration, so the analyst's console is worth checking.

Second, give Helm more time. For a database larger than a few gigabytes, add `--timeout 30m` to the server chart upgrade so that Helm waits for the migration:

```bash
helm upgrade cma-server kubernetes/server/chart --namespace cma-server -f cma-server-values.yaml --wait --timeout 30m
```

Run it from the new archive's top directory.